A regional sales director at an industrial supplies company wants her team to handle selling, marketing, quoting and customer service for business buyers in the same AI assistant they already use for writing. Her company is on the Claude Team plan, and she wonders whether anything built for Salesforce is ready for everyday use or still in an early trial.

The answer is Salesforce in Claude, a plugin listed in the Claude marketplace. Its listing describes its purpose in one line: "Sell, market, quote, and serve B2B buyers, all from Claude." B2B means business-to-business, which matches her customers. The plugin is generally available on two plans, Claude Team and Claude Enterprise. Since her organization is on Team, its plan qualifies, and a company on Enterprise would qualify as well.